**Q: A colleague told me Bubble moved to Sonnet 4.6 and got lower costs without losing quality. True, and how did they check?**

A: Your colleague is right, by Bubble's account. After switching from its previous provider to Claude, the no-code platform built an internal evaluation suite to benchmark each model upgrade against quality, latency and cost. When Bubble moved to Claude Sonnet 4.6, the model matched the output quality of larger models at lower cost and with faster response times. The case study reports reduced inference costs, the cost of running the model, while app generation quality was maintained. AI Engineering Lead Zachary Tessler said, "The resulting apps still have all the sophistication and visual quality we were previously seeing, but with much faster responses."